**When a Rivet app's install redirect or OAuth callback fails**

A failed redirect from the install page, or an error at the OAuth callback, calls for comparing two places: the OAuth redirect registered in the Marketplace and the redirect given to the Zoom Rivet SDK. They need to be an exact match, and the Rivet side is held in `installerOptions.redirectUri`. A further check is that a value has been set for `stateStore` and that it stays stable. This advice is from the "OAuth install/callback fails" entry of "Rivet Common Issues" in the Zoom plugin's `rivet-sdk` skill.